**Code review: an IP allowlist update that would drop existing ranges**

A teammate submitted this Python SDK script to admit a new range through the Admin API's beta IP allowlist endpoints. The allowlist, which limits the addresses that can reach the organization, currently holds `198.51.100.0/24` and `203.0.113.0/24`.

```python
client = anthropic.Anthropic()

client.beta.organization.ip_allowlist.update(
    ip_ranges=["2001:db8::/48"],
    ip_ranges_version="09b7842f4c2732d8848f1d4c2fa72b037903aaa8568c48d3db55a3c7bed395a8",
)
```

**Blocking: this replaces, it doesn't append.** `ip_ranges` becomes the entire list, so the request asks to remove both IPv4 ranges. A single call like this can cut off users and other systems. The API's own check is narrow: it verifies only that the sender's address remains on the list, and only while the allowlist is on. If the script runs from inside the new IPv6 range while the allowlist is off, nothing in that check stops it.

**Blocking: a removal may not be reversible.** A range that is over the allowlist limits can't be added back once it has been removed.

**Change requested: read the version, don't hardcode it.** Both `ip_ranges` and `ip_ranges_version` are required, and the version should come from a fresh read. When it no longer matches the stored list and the request would alter that list, the API answers 409 and saves nothing. The recovery is a new read, the same change applied to the result, and another send.

Suggested revision:

```python
client = anthropic.Anthropic()

current = client.beta.organization.ip_allowlist.retrieve()
client.beta.organization.ip_allowlist.update(
    ip_ranges=[*current.ip_ranges, "2001:db8::/48"],
    ip_ranges_version=current.ip_ranges_version,
)
```